Exposing an action to an MCP client means giving it a name, describing it, declaring its inputs and supplying code that runs it. In the MCP TypeScript SDK the inputs are zod fields, such as `z.string()` or a bounded number like `z.number().int().min(1).max(50).default(10)`. A tool that only reads is marked with `annotations: { readOnlyHint: true }`, and its async handler returns `{ content: [{ type: "text", text: ... }] }`. All of this is passed to `server.registerTool`, as in the `build-mcp-server` scaffold's `get_item` tool:

```typescript
server.registerTool(
  "get_item",
  {
    description: "Fetch a single item by its ID.",
    inputSchema: { id: z.string() },
    annotations: { readOnlyHint: true },
  },
  async ({ id }) => {
    const item = await upstreamApi.get(id);
    return { content: [{ type: "text", text: JSON.stringify(item) }] };
  },
);
```